**Why switching models won't rescue a conversation from another organization**

A teammate in a different organization hands you a conversation, and your attempt to carry it on is rejected. Trying another Claude model doesn't address the cause, since Claude Code and the Claude Agent SDK can answer with a 403 error whichever model is selected. Two steps resolve it, in order. Clear any key or token that belongs to some other organization, as it can override the credential you mean to use. Then authenticate with a credential from the organization where the conversation began.